**Will my `credentials()` function hit our auth server on every single Claude request? That would be a lot of token calls.**

It won't, because the Anthropic Rust SDK (in beta) caches the result. `credentials()` is the client builder method that takes an async function for fetching your own access token. The client keeps the returned token and refreshes it in two situations: ahead of its expiry, or after a 401 response. Inside the function, wrap the secret in `AccessToken::new()` and attach `.expires_in(lifetime)` only when the token response reports a lifetime. Here, `token` is the response from the `oauth2` crate:

```rust
let access_token = AccessToken::new(token.access_token().secret());
anyhow::Ok(match token.expires_in() {
    Some(lifetime) => access_token.expires_in(lifetime),
    None => access_token,
})
```